**The `multi-agent-team` example (Anthropic Terraform provider)**

`multi-agent-team`, at `examples/managed-agents/multi-agent-team/` in anthropics/terraform-provider-anthropic, creates a coordinator agent with two specialists. It is one of the Claude Managed Agents examples for the Anthropic Terraform provider, which manages an Anthropic organization and Managed Agents resources as code. The example is a complete configuration and needs an API key or profile for the target workspace.